On a catering-order platform, an agent session that worked an hour ago now refuses a planner's messages with a 400, and the backend's reply to a pending menu-price lookup was refused as well. The on-call developer wants to halt the agent while investigating.

The platform uses Claude Managed Agents (beta, header `managed-agents-2026-04-01`) with async tools, set through the `async_tools` field. One cause fits both symptoms: the workspace doesn't allow the session's inference geography. In that case the API rejects `user.message` events with status 400, and an answer to a call might get the same error.

Halting is still possible, because the agent can be interrupted while the geography is disallowed. The developer can send a `user.interrupt` event right away. To get messages accepted again, allow the session's inference geography in the workspace once more.